**Q: As a workspace admin, can I give claude-tag-oncall standing instructions without each team importing them during setup?**

Yes. The claude-tag-oncall README describes two ways to shape the plugin's output, and the second is meant for admins. An admin can ship standing instructions alongside the plugin through admin-controlled configuration that delivers the plugin and its standing instructions together. Those instructions arrive with the plugin itself and need no per-team setup. The first way works at team level: the `oncall-init` setup skill finds a runbook doc or repo with standing instructions, such as a CLAUDE.md, and asks whether to import them.